The tool runner, a beta part of the Claude API TypeScript SDK, handles streaming with tools when it is created with `stream: true`. Reading it takes two nested loops. The outer one steps through the runner's iterations, which are messages, and the inner one processes the stream events of the current iteration. In this example `getWeather` is a tool defined with `betaZodTool`.

```typescript
let runner = client.beta.messages.toolRunner({
  model: "claude-opus-5-6",
  max_tokens: 64000,
  tools: [getWeather],
  messages: [
    { role: "user", content: "What's the weather in Paris and London?" },
  ],
  stream: true,
});

for await (const messageStream of runner) {
  for await (const event of messageStream) {
    console.log(event.type);
  }
}
```